Marcus submitted a proposal about MCP Apps, the official Model Context Protocol extension for interactive user interfaces, and saw it closed without a group vote. He wonders whether that was allowed. He also hopes to become a formal member of the group someday.

In the MCP Apps Working Group, the WG Leads act autonomously on three matters: meeting logistics and scheduling, prioritizing proposals within the group, and triaging or closing in-scope SEPs, the proposals used in MCP. For SEP triage and closure the Leads must document their rationale, so Marcus can expect a written reason for the closure. Membership works differently: approval of a new WG Member rests with WG Member sponsors. If Marcus wants to join, he needs sponsors among the WG Members.